Kofi writes embedded firmware. His toolchain puts build output in `/tmp/build` and caches in `~/.cache/my-tool`, both outside the project, and the builds that Claude Code runs for him fail on those writes.

Claude Code's Bash sandboxing limits where Claude's shell commands can write. To let sandboxed commands write to more folders, Kofi lists them under `sandbox.filesystem.allowWrite` in `~/.claude/settings.json`:

```json
{
  "sandbox": {
    "filesystem": {
      "allowWrite": ["~/.cache/my-tool", "/tmp/build"]
    }
  }
}
```

Before adding a folder, he checks that it is off his `$PATH` and away from shell startup files such as `~/.bashrc`. A command could otherwise write a program there, and that program could later run outside the sandbox. On Linux and WSL2, each folder has to be created before it is added.